To estimate average tokens per call, the developer of a lab-notebook assistant keeps her own request counter and divides legacy usage-report figures by it. The legacy Usage and Cost API had no request counts, and its usage report left code execution out.

The Usage and Cost Analytics API (beta) makes the counter unnecessary. It adds `requests` on both the usage and cost endpoints, and `total_tokens` on usage rows. In the Python SDK:

```python
import anthropic

client = anthropic.Anthropic()

rows = client.beta.organization.analytics.usage.list(
    starting_at="2026-09-01T00:00:00Z",
    ending_at="2026-10-01T00:00:00Z",
    group_by=["model"],
)

for row in rows:
    label = row.group.model or "no model (code execution)"
    print(label, row.usage.total_tokens, row.usage.requests)
```

Code execution now shows up as usage rows with `model: null`, so per-model logic has to tolerate a missing name. On the cost endpoint, `requests` is `null` on every row when grouping by `cost_type` or `token_type`.